**agents-md mod and `--add-dir`**

The agents-md mod is the Claude Code plugin that reads `AGENTS.md` files as project instructions. Directories added with `--add-dir` contribute no `AGENTS.md` through it, even in the two modes that otherwise load such files, `claude-md-or-agents-md` (the default) and `claude-md-and-agents-md`. Claude Code's engine, by contrast, can load the `CLAUDE.md` of those added directories. The mod's README lists this as one of seven remaining differences from `CLAUDE.md` handling.